`tls.crt` is the entry that holds the server certificate in the `mcp-tunnel` secret of a Helm-installed Claude Enterprise MCP tunnel stack, in the namespace of the same name. Extract it, base64-decode it, and pass it to `openssl` to print the end date:

```bash
kubectl -n mcp-tunnel get secret mcp-tunnel -o jsonpath='{.data.tls\.crt}' | base64 -d |
  openssl x509 -noout -enddate
```

If the install was given another install name, substitute that name wherever `mcp-tunnel` appears. The check is for installs that use a setup token or your own certificate authority.